**Counting space in a long code-review session**

A code-review bot feeds large pull requests to Claude and reuses a long style guide through the prompt cache. Its home-made space tracker adds up only the diffs and Claude's visible comments. The developer also lets reviewers adjust request settings in the middle of a session, without considering the cache.

Thinking affects both habits. On Claude Platform, thinking counts against the context window, so a tracker that leaves it out is missing part of the total. Thinking also interacts with the prompt cache, and certain changes can invalidate that cache.

The developer updates the tracker to account for thinking alongside diffs and comments. Before keeping the mid-session controls, he checks each adjustable setting against the changes that invalidate the prompt cache when thinking is in use.